**I killed the sandbox on our self-hosted Claude Managed Agents server. How do I cut off the worker's token for that session from Python?**

Force-stop the session's work item, meaning its entry in the environment's queue. Doing so ends the token that the worker holds for the session. You must act as an administrator, and you need both the session ID and the environment ID. With the Python SDK, the call lives under `client.beta`:

```python
client = Anthropic()

work = client.beta.environments.work.stop(
    "sesn_local_011CZkZAtmR3yMPDzynEDxu7",
    environment_id="env_local_01595EKxaaTTGwwY3kyXdtbs",
    force=True,
)
print(work.state)
```

Confirm that the printed state is `stopped`. If the session has been deleted, the request fails with a `404` error.